The Primary Owner of a retailer's Claude organization wants to change whether a certain feature is available. She has looked through organization settings and reviewed her teams' roles, and nothing she can adjust makes a difference.

One explanation on a Claude Enterprise plan is a platform-level override. Anthropic may force-enable or force-disable some features for an organization as part of its contract, and these can't be changed in organization settings. Overrides work in both directions: a feature may be held on or held off.

They form the first level of the four-level precedence chain that determines feature access. The organization-level setting, custom role permissions and the member's own setting come after it. If an override is the cause, it stems from the retailer's contract with Anthropic, and no toggle in organization settings will change it.